**How many identity references a QuickDesign avatar needs**

A single photo suffices to fix a person's identity in a QuickDesign generation with nano-banana-2 or Seedance 2.0 R2V (reference-to-video), according to the QuickDesign skill in anthropics/claude-plugins-community. Repeating the same face brings no gain in likeness and leaves the model confused. The skill therefore counts it as a common mistake to submit the avatar in both the `@Image1` and `@Image2` positions.